**I assumed the repo link in a Claude Code plugin manifest can only be a bare URL string. True?**

No. The complete sample `plugin.json` in the manifest reference of the plugin-structure skill (plugin-dev plugin, claude-plugins-official repository) writes `repository` as an object with two keys, `type` and `url`. The `type` is `"git"`, and the `url` holds the repository address. That sample gives `author` in object form too, with `name`, `email` and `url`. All names and addresses below are placeholders from the fictional "enterprise-devops" plugin:

```json
{
  "author": {
    "name": "DevOps Team",
    "email": "devops@company.com",
    "url": "https://company.com/devops"
  },
  "repository": {
    "type": "git",
    "url": "https://github.com/company/devops-plugin.git"
  }
}
```

A plain URL string also appears in the same reference: its "Recommended Plugin" sample uses `"repository": "https://github.com/janedev/code-review-assistant"`.